`plan` mode in the Claude Agent SDK can hand some calls to auto mode's classifier, a model that reviews actions and allows or blocks them, instead of your `canUseTool` callback. This applies when auto mode is available and no allow rule approves the call. Calls that can go this way include shell commands, web fetches, web searches, and calls to MCP tools that their server marks read-only. With the review off, web searches and read-only MCP tool calls lacking allow-rule approval reach the callback.